# Worked example: a long turn relayed from claude.ai

A user chats in claude.ai with a connector to the Managed Agents MCP server (TypeScript), the quickstart at `managed-agents/mcp-server-typescript` in anthropics/claude-quickstarts. The Project carries the quickstart's relay-mode custom instructions, recommended because the quickstart says that an unguided frontend Claude will try to answer on its own rather than relay to the backend Managed Agent.

**First message.** The user asks for work that involves a big repo clone. The instructions call for `list_agents` if needed, then `create_session`, then `send_message` with the user's text verbatim, then `wait_for_idle`, which blocks while the agent works.

**The quiet stretch.** No bytes go to the HTTP response during the work, and Bun drops a connection after `idleTimeout` seconds of silence, 10 by default. `src/server-http.ts` raises that to 30 and emits an SSE keep-alive comment every 5 seconds, so the wait survives. Had a proxy still cut the call, the cause would be an idle timeout under 5 seconds or buffered SSE.

**The deadline.** On a turn of several minutes, the MCP client might time out the tool call first, so a smaller `timeout_sec` was passed. At that mark a timer drops the stream, even if the session has emitted nothing. The result is `status: "timeout"` with a `last_event_id`, and the agent is still running. Calling `wait_for_idle` again continues the wait, and polling `get_session` plus `list_events(after_id=...)` is the alternative.

**The result.** The next call returns `status: "idle"`, the only status meaning that the agent ended its turn. The instructions require the `reply` verbatim, with no paraphrase and no answer from the frontend's own knowledge. With `requires_action`, `retries_exhausted`, `budget_reached`, `refusal` or `terminated`, the `reply` might have been a half-finished preamble.

**Second message.** Later turns need only `send_message` followed by `wait_for_idle`.